**Q: Does Claude Platform tell anyone when a teammate changes our OpenTelemetry export, or when it breaks? I'd rather not watch the Console all day.**

Email notifications cover both situations. A telemetry destination is an endpoint that receives the Claude API's OpenTelemetry spans, and your organization's admins can get an email about it in these cases:

- Someone adds a destination.
- Someone changes where a destination sends or what it sends.
- A destination's deliveries keep failing.
- The API disables a destination.

The disable notice is worth acting on quickly, since the API drops a destination's spans while it is disabled and doesn't send them after it is enabled again.